The Claude API Rust SDK (`anthropic`, in beta) is async only, and it needs Rust 1.94.1 or later plus a C compiler. Two commands install it together with Tokio:

```bash
cargo add anthropic
cargo add tokio --features macros,rt-multi-thread
```

Projects that call the Admin API run one more command, `cargo add anthropic --features admin`, which turns on the `admin` feature.